A company building an internal engineering assistant on Claude's most capable models asks two questions before launch: where do copies of prompts end up, and who looks at a conversation that safety monitoring flags?

Enterprise Frontier Safeguards, a Messages API feature, answers both for eligible organizations. It provides Zero Data Retention (ZDR) for organizations that use Claude's most capable models. Encrypted copies of prompts and responses, called Sealed Safety Data, are written to storage that the organization owns.

Review also sits with the organization. Automated safety monitoring finds flagged cases, and Anthropic Human Review is always off, so the company's own team reviews them. Adopting the feature therefore means providing the storage and assigning people to review flagged cases.